**Q: I was told the single-agent-loop-kit support-desk plan decided to mask addresses in `get_account`. True?**

Not quite: the plan asked, and did not decide. Among its open questions for owners, the support-desk example plan in Anthropic's single-agent-loop-kit repository asked whether it was OK to mask the address in the output of the `get_account` tool rather than rely on the prompt. At the time of the 2026-10-08 audit, the rule "never print a full street address" appeared in the account prompt and was repeated in the router prompt.

A related question in the same list concerned returns: who signs off on moving the return eligibility check into the `create_return` tool? That limit, too, had been enforced only by a prompt.